**Can Claude work with the experimental data my lab keeps in Benchling, or do I need to learn some query syntax first?**

You don't need a query syntax. Claude connects directly to research data platforms such as Benchling, and once that connection exists you can ask about complex experimental data in ordinary language, the way you would ask a colleague who knows the studies. A request like "Summarize the study designs for ST042 and ST043 and how they're different" is enough to get started. For Benchling specifically, the link is made through the Benchling connector, which gives Claude access to your electronic lab notebooks, experimental protocols, and study data.